**Sizing agentic risk rather than waiting it out**

The advantage goes to organizations that learn now to size and accept the risk of agentic AI, because the web is adversarial, models change quickly, and holding out for zero risk would mean waiting indefinitely. That argument, made by Anthropic Deputy CISO Jason Clinton, rests on controls, attestations and white papers that are available starting at trust.anthropic.com. It is the concluding position of his article "Zero risk isn't the job: a CISO's guide to agentic AI."